The shared company profile of Anthropic's claude-for-legal plugins holds a fixed set of answers, according to the privacy-legal cold-start-interview skill. These are practice setting, company name, industry, what the company sells, size, jurisdictions, regulators, risk appetite and escalation names. They are not to be re-asked once the profile exists. Plugin-specific questions stay per-plugin, for example playbook positions, review framework, house style and supervision model.